**I belong to several organizations and the Verification Portal blocks me with "Admin access needed". Should I request a higher role?**

Check the organization first. Confirm that you're signed in to the one that you want to link the cloud account from, and if you aren't, open Anthropic's Verification Portal in the right organization.

Once you're in the correct organization, your role decides the next step. If you hold a role that can link accounts, click **Try again**. If you don't, ask someone who has that role to link the account.

"You have view-only access here" is a different message. In that case, don't switch organizations to get the **Link account** button, because you can't move the link afterward.